**One of the agent threads in my workflow crashed. I assumed that fails the whole run, yes?**

Not necessarily, because the workflow decides. In Claude Managed Agents (beta), a workflow run's agents work in separate threads. If a thread fails or can't be created and the workflow lets that end the run, the result is an `error` of type `program_error`. Otherwise the run can still finish with:

```json
{"type": "completed"}
```

That result says only that the workflow finished running. It doesn't say whether the work passed, so it can hide a failed thread. To find failed work, read the events of each of the run's threads, which are those whose `session.thread_created` event had the run's `workflow_run_id`.